A brewery's keg-tracking app lets an agent issue deposit refunds through a function that lives in the brewery's own backend. The developer wonders whether approval rules reach that function, or only the tools that Anthropic runs.

They reach it. Claude Managed Agents applies permission policies to custom tools as well as to the agent toolset and MCP toolsets. The catch is who does the work: a custom tool is executed by your application, so the application has to act on the outcome itself. The agent emits an `agent.custom_tool_use` event, and the backend reads its `evaluated_permission`. If the call is allowed, it runs the refund and returns a `user.custom_tool_result` event.

Under `always_allow`, the default for custom tools, each call arrives marked `allow`. For refunds that a person should see first, `always_ask` holds the call until a `user.tool_confirmation` is sent.